A marketing coordinator at a dental supply company keeps getting decks returned by the brand team. Each time, Tomás has assembled slides with a generic tool, and each time the reviewer's note says that they don't look like company material. He wants slides that follow the company's brand guidelines without reworking each one by hand.

Claude for PowerPoint, also known as Claude in PowerPoint, suits this need. The user describes what they need, and Claude generates slides that match the user's brand guidelines. Tomás works inside PowerPoint and writes his request in ordinary words, for example: "I need slides that introduce our new sterilization product line to clinic owners." The description is his part of the work, and Claude produces slides that fit the brand guidelines of his company.